A custom Claude skill that needs to reach an external service should not carry an API key or password written into its skill.md or its scripts, because hardcoding sensitive information is something to avoid. Skills obtained from someone else call for care too, so review a downloaded skill first and enable it afterward. For the external access itself, the recommended route is an appropriate MCP connection.